**Tunnel client limit and Docker Compose token switches**

The tunnel client limit matters when you replace the connect token of a Claude Enterprise MCP tunnel on Docker Compose. For a short time the host runs a second tunnel client beside the old one, so the tunnel has to be below its limit before you begin. If the second client fails with `at capacity`, recovery removes it and restores the old token if needed. At the step **Correct what failed**, you then follow the guidance titled "The tunnel is at capacity".